**Writing a unit test for how our service reports a failed browser action back to Claude. What should it assert?**

Four things. For the Claude API's browser use tool (`browser_toolset_20260801`), a failed call is answered with an ordinary error `tool_result`, so check that:

1. `is_error` is `true`.
2. The content is text that says what went wrong.
3. `"toolset_name": "browser"` is echoed.
4. There is no `browser_state` block, the structure that reports open tabs and state changes. The API rejects one on an error result.

This fixture passes all four checks:

```json
{
  "type": "tool_result",
  "tool_use_id": "toolu_01LeUTyqkhRxBFq1QTG3pkwN",
  "toolset_name": "browser",
  "is_error": true,
  "content": "Error: Navigation refused. Only http and https URLs are allowed."
}
```